**`inferenceTokenWarningPercent` in Claude Desktop on 3P**

`inferenceTokenWarningPercent` ("Token limit warning") warns users once they have used that percent of their token limit. It is an integer from 1 to 100, acts as 75 when unset, and has been available since version 4.29.0. At 100, the only warning comes at the limit itself. The key has no effect unless `inferenceMaxTokensPerWindow` and `inferenceTokenWindowHours` are both set. Because usage is counted each time Claude finishes a reply, a single long-running request can reach the limit before any warning shows.